Your sandbox image gets no inspection or verification from Anthropic when you self-host environments for Claude Managed Agents (beta). Its quality and the hardening of its runtime are yours to manage. Three recommended practices are running as a non-root user, making the root filesystem read-only, and dropping any Linux capabilities that the sandbox has no use for. A supply-chain compromise in the image cannot be detected from Anthropic's side.